**Occupation and task tools of the Anthropic Economic Index plugin**

The Anthropic Economic Index plugin is a read-only plugin for Claude that queries the Anthropic Economic Index, a public dataset on how Claude is used across countries, occupations, and tasks. Two of its nine tools deal with occupations and work tasks: `econ_index_get_occupation_usage` is the occupation tool, and `econ_index_list_top_work_tasks` is the work task tool.